**Which attribute spelling matches your `mcp` version**

Code that inspects a tool's hints in the Python Agent SDK has to know which major version of `mcp` is installed. Snake_case access such as `.read_only_hint` is for `mcp` 2.x, while camelCase access such as `.readOnlyHint` is for `mcp` 1.x. The rule applies when reading from the SDK's `ToolAnnotations` class. One attribute needs no such check: `.maxResultSizeChars` can be read under either `mcp` version.

```python
from claude_agent_sdk import ToolAnnotations

hints = ToolAnnotations(readOnlyHint=True, maxResultSizeChars=100000)

print(hints.read_only_hint)      # on mcp 2.x
print(hints.maxResultSizeChars)  # on mcp 1.x and 2.x
```